# Decision Guide: Which Claude Retirement Dates Apply to Your Platform

A Claude model's retirement date, the day it stops being available, depends on who operates the platform you call it through.

**If you use the Claude API,** the dates on Anthropic's model deprecations page apply. Anthropic posts each retirement there and emails customers who have active Claude API deployments of the model. Publicly released models get 60 days' notice at minimum.

**If you use Claude Platform on AWS, Claude Models on Google Cloud (Anthropic managed), or Microsoft Foundry,** you are also on an Anthropic-operated platform, so the same page governs. When one of these platforms has a different date for a model, the page states that date together with the platform's name. Claude Opus 4.5 shows how this works: its retirement date is January 22, 2027, but on Microsoft Foundry it retires on February 22, 2027 for Azure subscriptions that sent requests to it before January 22, 2027.

**If you use Amazon Bedrock (`bedrock-mantle` or `bedrock-runtime`) or Claude Models on Google Cloud (Google managed),** you are on a partner-operated platform. These set their own retirement schedules, so both a model's lifecycle status and its dates can differ from Anthropic's. Consult the model table for that platform.

Google Cloud appears in both groups, so confirm whether your offering is Anthropic managed or Google managed.

On any cloud platform, including those Anthropic operates, look up the dates that apply to you instead of relying on a deprecation email.